On Claude Fable 5.2, a Messages API request with thinking type `enabled` gets a 400, whereas a request that omits the `thinking` key already runs adaptively. This affects anyone adding `block_binding`, the beta object (header `thinking-binding-controls-2026-08-01`) that sets how stale replayed reasoning is handled under preserved thinking. For models that run that check, the type to write next to the object is `adaptive`:

```json
"thinking": {"type": "adaptive", "block_binding": {"prefix_mismatch_behavior": "drop_block"}}
```